**Preparing laptops for a workshop**

An IT trainer, Adaeze, is running a class where attendees build a small Java program that lets Claude for Desktop fetch weather data. Several lab machines still carry Java 11, and she needs a checklist before the day arrives.

The class follows the Java quickstart for a Model Context Protocol (MCP) server, which is based on Spring AI auto-configuration and boot starters. Its system requirements are Java 17 or higher and Spring Boot 4.1.x or higher, so the Java 11 machines need an upgrade first.

To start the project, each attendee uses the Spring Initializer at https://start.spring.io/ to bootstrap it, then adds the `spring-ai-starter-mcp-server` and `spring-web` dependencies. Adaeze should also note that this server uses MCP protocol version 2025-11-25, so clients supporting only 2026-07-28 cannot connect to it.